Growing the tool set after the first request is risky on Claude API models with preserved thinking (Claude Mythos 5.1, Sonnet 5.5+, Claude Haiku 5.5 and others), since the API compares each replayed thinking block with the tools and messages that preceded it. Appending a regular tool is never allowed for that reason. Only a deferred tool that has not been referenced escapes the comparison, so the new entry is marked `defer_loading: true` as it joins `tools`. To make it known to the model, the application then appends a `role: "system"` message with a `tool_addition` block, which requires beta `mid-conversation-tool-changes-2026-07-01`.